In the HTML sample for "Link your Claude organization", `/claude/billing/link` is an example `href`. It represents the route on the developer's back end that starts the Linked billing approval. The sample, with its logo SVG abbreviated:

```html
<a class="claude-button" href="/claude/billing/link">
  <svg ...>...</svg>
  Link your Claude organization
</a>
```

Linked billing is part of Claude Platform OAuth, which is in beta, can change, and might not be suitable for production use.